**My script checks for a 201 after creating a Claude Tag Bundle Domain. Is that the right status, and what comes back in the body?**

Check for HTTP 200 instead. A successful call to the Claude API's beta Create Bundle Domain endpoint returns 200 with the new Bundle Domain, a network rule that allows or blocks requests in the sessions that can use a Claude Tag Bundle.

The object's `type` is `"bundle_domain"`, and it has eight fields: `id`, `action`, `bundle_id`, `created_at`, `match`, `read_only`, `type`, and `updated_at`. The `id` identifies the rule itself, `bundle_id` names the Bundle that holds it, `action` says whether it allows or blocks, and `match` describes the covered requests. If another Bundle Domain of the Bundle has the same `match` and `action`, you get a 409 with `domain_already_exists`.